**Q: What should I search our codebase for before allowing `anthropic` 1.0 in our Python requirements?**

Start with what v1.0 of the Anthropic Python SDK removed on August 20, 2026. The long-deprecated surface it dropped included:

- `temperature`, `top_p`, and `top_k` on Messages methods
- the legacy Text Completions API
- `compaction_control`, the client-side option in the tool runner

Next, check your interpreters, because v1.0 required Python 3.10 or later. That list covers the headline removals rather than the entire release. The v1 migration guide, `MIGRATION.md` in the `anthropic-sdk-python` repository, listed every change with before-and-after snippets, so read it alongside your search results.